A community theatre's agent posts to the mailing-list service through a connected MCP server. The producer insists on reading anything before it goes to two thousand subscribers, and the developer assumed that server-side evaluation would bring such calls to her.

It may not. The `auto` permission policy in Claude Managed Agents is not a human checkpoint: a call that the server determines to be safe runs before any person sees it, and its effects may not be reversible. When a person must review calls first, the policy to use is `always_ask`:

```json
{
  "type": "mcp_toolset",
  "mcp_server_name": "mailing_list",
  "default_config": { "permission_policy": { "type": "always_ask" } }
}
```

Calls to that server's tools then pause with `evaluated_permission: "ask"` until the app sends a `user.tool_confirmation` whose `result` is `"allow"` or `"deny"`. An individual `configs` entry can set the policy for a single tool instead.